Two parts of a car-rental booking assistant report to the same monitoring tool, yet only one of them shows what customers typed. The backend developer assumed a single switch controlled this for the whole company.

OpenTelemetry tracing for the Claude API has no such shared switch. A trace records one request through your system, and its steps are called spans. Whether spans carry model prompts and responses depends on the content mode, and every destination and every Anthropic SDK client has its own. A destination's mode is chosen when you add that destination in the Claude Console. An SDK client's mode is chosen when you configure the SDK.

To make both parts match, the developer checks each place separately. The choices are Metadata only (`metadata_only` in the SDK), which is the default, and Full content (`content` in the SDK).